Staying under every published number does not guarantee that a dynamic workflow will start in Claude Managed Agents (beta). A session may have fewer than its default 10 runs open and still see an agent's workflow refused, since the server limits workflows in additional ways. After a refusal at the start there is no run to follow or wait for. The signal that a client should handle is the `workflow_run.error` event.